Imagine a script whose calls to Anthropic's Compliance API all succeed except one, which comes back as a 404 reading only `Not found`. The reply cannot say whether the credential was rejected or the route is wrong, because both cases share status, type and message and neither depends on a resource ID; even list calls like `GET /v1/compliance/activities` can produce it. With a correct header and key, the failing path is the suspect, and the place to verify it is the Compliance API reference.